A recurrence value of `no_searchable_history` on a nonconformance report (NCR) must never be presented as a first occurrence, because it is not one. The value is a result of the history search performed when the NCR was created. Claude is told to carry the recurrence finding from that search forward, giving it heavy weight, instead of working it out again. These directions make up part of the recurrence check in the root-cause-capa skill of Anthropic's Claude for Manufacturing plugin.